`stop_reason.type` is the field on a Claude Managed Agents `session.status_idle` event that explains why the session went idle. It takes four values. `requires_action` says that the agent is waiting on a client-side event. `retries_exhausted` marks a terminal failure. `end_turn` signals normal completion. `budget_reached` says that the session hit its spend cap and paused. A client reading the session's event stream branches on this field to choose between continuing and breaking out of its loop.